**For Zoom raw video on Windows, should I just `new` up a renderer object like any other C++ class?**

No. The Windows raw video capture guide in the Zoom plugin, a partner-built plugin in Anthropic's knowledge-work-plugins repository, says to call the global function `createRenderer()`, with a lowercase c, and to use neither `CreateRenderer()` nor `new`. Step 5 of the guide shows it:

```cpp
IZoomSDKVideoSource* videoHelper = nullptr;
ZoomSDKRendererDelegate* videoDelegate = new ZoomSDKRendererDelegate();

SDKError err = createRenderer(&videoHelper, videoDelegate);
if (err != SDKERR_SUCCESS || !videoHelper) {
    delete videoDelegate;
    return;
}
```

The `new` in that code builds the delegate, your own class that receives the frames. The renderer helper, an `IZoomSDKVideoSource*`, starts out null and is passed by address. When creation fails, the example deletes the delegate before returning.